**Custom server or org server? Only one federates to Claude**

Okta can issue tokens from its org authorization server or from a custom authorization server, and Workload Identity Federation to the Claude API works only with the second kind. Okta publishes no signing keys for tokens that the org server issues directly, so external parties cannot validate them. A custom server is recognizable by the ID in its URL, as in `https://<your-domain>.okta.com/oauth2/<auth-server-id>`. That whole URL, with the `/oauth2/<auth-server-id>` path included, is what the Anthropic federation issuer requires in `issuer_url`.